**Q: With the Overstappen.nl plugin for Claude, I can just ask which energy supplier is cheapest for my usage and stay in the conversation, right?**

Yes, according to the plugin's listing in the Claude marketplace. It names two things that you can do: ask for the cheapest energy supplier for your consumption ("de voordeligste energieleverancier voor jouw verbruik"), or receive personal advice on switching ("een persoonlijk overstapadvies"). The listing says that both happen "zonder de chat te verlaten", meaning without leaving the chat. Overstappen.nl is described as a way to compare Dutch energy contracts, so these requests concern the Dutch energy market.